If HIPAA eligibility is a condition for a workload, building it on versioned agents that are created once and referenced by ID in each session will not meet that condition. That design is Claude Managed Agents (beta), which is not eligible for HIPAA. No sub-feature is carved out, so the agent configuration, which defines an agent's persona and capabilities, is ineligible along with the rest.